**Q: "Failed to create egress credential. Check your inputs and try again." Which inputs? This is Claude Tag's custom connector form.**

The message doesn't name the cause, so begin with two values and then save again.

1. **Allowed websites**: compare every host you entered with Claude Tag's host rules for allowed websites. On this form a wildcard is allowed as the leftmost label, but `*` alone isn't.
2. **Private key (PEM)**, if the credential type is **OAuth 2.0 JWT bearer**: the key must be a PEM-encoded RSA private key with no passphrase. Saving fails for a JWK (a JSON object) pasted as-is, for a PEM-encoded key that isn't RSA, and for a key that has a passphrase.